**Putting Claude's memory files in cloud storage**

Cloud storage can hold the files that Claude saves between sessions, and so can a database, encrypted files or a disk. You write the storage operations, while an SDK helper looks after the tool interface and the loop of requests and results. For the Claude API memory tool, pick the helper by language, from the SDK's beta namespace:

- Java: implement `BetaMemoryToolHandler`.
- TypeScript: use `betaMemoryTool`.
- C# or Python: subclass `BetaAbstractMemoryTool`.

Only these four SDKs have memory helpers.